**MCP connection problems: a checklist**

Connection problems with a Model Context Protocol (MCP) server are worked through in five steps:

1. Check the client logs.
2. Verify that the server process is running.
3. Test the server standalone with the MCP Inspector, an interactive testing UI.
4. Verify protocol compatibility by calling `server/discover`, which shows the protocol versions the server supports.
5. Check the per-request `_meta` fields, inspecting them together with the `server/discover` response to confirm that both sides declared what you expect.